**Order of work for a single-profile EFS rollout**

*I need to write tickets for this. What are the steps, in order, to run our Claude Platform app under Enterprise Frontier Safeguards with one user profile?*

This path applies when you answer No to the question about your end users and hold the key and bucket. If your organization isn't set up for Enterprise Frontier Safeguards (EFS) yet, do that first, and use the Claude Console for its workspace step. Then:

1. Get one user profile approved for your whole application.
2. Send that profile's ID on every request, in the `anthropic-user-profile-id` header, through the workspace with EFS on.

Finish with verification: after the approval and before real traffic, send test requests and check that new objects appear in your bucket.